**Archive or delete for sessions I'm finished with?**

*Our Claude Managed Agents project has hundreds of finished sessions. A few I might reread; most I never will. Which operation fits which group?*

The choice depends on whether you want the history to survive. Archiving a session in Claude Managed Agents (beta) keeps its history, so it suits the sessions you might reread. It does not clear anything from that history.

Session history is kept until the session is deleted. For the large group you will never open again, delete them. Deletion also removes the files a session produced, and it is not possible while a session is `running`. If some events are worth keeping from a session you delete, copy them to your own logs with the events API first.